In March, a developer tightened the scoring rules for her Claude-based subtitle-translation tool. In May, a teammate set a new prompt's score beside one from February and concluded that quality had dropped.

That comparison is invalid, because scores from before and after a grader change are not comparable. The grader is the function that turns an output into a score, and the two numbers came from different versions of it.

An evaluation that stays reproducible over time needs three things. Its dependencies are pinned. Its case set and grader are versioned together, so that any score can be tied to the cases and the rules that produced it. Its environment is specified. With joint versioning in place, the teammate would have seen that February and May belonged to different versions and compared only scores from the same grader.